# Seven Financial Charts Compared

The initiating-coverage skill, in the equity-research plugin of Anthropic's anthropics/financial-services repository, provides an initiation report template that prescribes a chart type for each financial topic.

| Chart | Type | Content |
|---|---|---|
| 1. Revenue Growth Trajectory | Line | Milestone annotations, growth % labels |
| 2. Revenue by Product/Segment (critical) | Stacked area | Mix shift, products driving growth |
| 3. Revenue by Geography (critical) | Stacked bar | Revenue by region over time |
| 4. Gross Margin Evolution | Line | Annotated drivers (scale, pricing, mix, etc.) |
| 5. Operating Margin Progression | Waterfall or line | Gross-to-operating-margin path, or EBITDA margin trend |
| 6. Free Cash Flow Generation | Bar + line combo | Bars for FCF, line for FCF margin % |
| 7. Key Operating Metrics Dashboard | Multi-panel | 3-4 key metrics |

Charts 2 and 3 are the only ones of the seven flagged as critical. Both stack revenue over time, with areas for products and bars for regions. Chart 5 offers a choice of form, since either a waterfall or an EBITDA (earnings before interest, taxes, depreciation and amortization) margin line satisfies it.

The dashboard draws on customer count or user growth, Average Revenue Per User (ARPU) or Annual Contract Value (ACV), customer cohort retention or net revenue retention, and a unit economic metric such as magic number or LTV/CAC, the ratio of customer lifetime value to acquisition cost.

Ahead of the charts sits an income statement table spanning a 3-5 year history, whose sample layout ends in an LTM (last twelve months) column. It reports Revenue with growth %, then Gross Profit, EBITDA and Net Income each with margin %, and finally free cash flow (FCF), with amounts in $M.